**Handover note: moving the ticket classifier from the Claude API to Amazon Bedrock**

You're inheriting a classifier that uses Claude prompt caching. Its shared instructions come to about 1,500 tokens and end in a `cache_control` breakpoint. These are the caching points to settle during the move.

*Is the prefix long enough?* That depends on the model, since minimums run from 512 to 4096 tokens. For the Sonnet and Haiku options:

- 512 tokens: Claude Sonnet 5.6, Claude Sonnet 5.5, Claude Haiku 5.5 (check the prompt caching docs before counting on these)
- 1024 tokens: Claude Sonnet 5, Sonnet 4.6, Sonnet 4.5, Sonnet 4
- 2048 tokens: Haiku 3.5
- 4096 tokens: Haiku 4.5

Our 1,500 tokens clear the first two groups and fall short on Haiku 3.5 and Haiku 4.5. Falling short is quiet: the marker is accepted, no error comes back, and the only trace is `cache_creation_input_tokens: 0`.

*Does the platform change the minimums?* They apply wherever a given model is offered. For Amazon Bedrock, however, the docs also direct users to AWS's prompt caching documentation for per-model minimums, failure behavior and usage-field names. Read it before porting the dashboard, which currently looks for the field named above.

*Who shares an entry?* Today two of our workspaces send this prompt, and the Claude API keeps a separate cache for each, as Claude Platform on AWS and Microsoft Foundry also do. That split lowers our hit rate even though the prompt is fine. Amazon Bedrock, like Google Cloud, isolates caches per organization. Note that Claude Platform on AWS and Amazon Bedrock differ here. Caches never cross organization lines on any of these platforms.